"Up to 28 days" is how Enterprise Frontier Safeguards (EFS, beta) expresses the retention period for Sealed Safety Data, the prompts, responses, and model reasoning that Anthropic encrypts in its own format. The words "up to" mark the figure as an upper limit. The count begins when the customer sends the request. This wording applies on Claude Platform, Claude Platform on AWS, and Claude Models on Google Cloud (Anthropic managed).